**Computer use is active in my Claude Desktop Code tab session, yet Claude won't type in my terminal or click in my browser. Why the restriction?**

That comes from the per-app access tiers, which set how much control Claude gets over each app during computer use. Browsers are capped at view-only, while terminals and IDEs are capped at click-only. The caps steer Claude toward the dedicated tool even with computer use active: Bash for shell commands, and the Browser pane or Claude in Chrome for browser work when either is available. Tiers are fixed by app category, so you can't change them. The permission prompt that appears the first time Claude needs an app shows which level of control applies to it.